The data filtering pattern suits large tool outputs such as logs. It belongs to programmatic tool calling on the Claude API, where Claude's Python code calls your tools in a code execution container (`code_execution_20260120` or later) and can process results before they reach the context window:

```python
server_id = "srv-01"
log_text = await fetch_logs({"server_id": server_id})
errors = [line for line in log_text.splitlines() if "ERROR" in line]
print(f"Found {len(errors)} errors")
for error in errors[-10:]:
    print(error)
```

The list comprehension keeps lines containing `ERROR`, and the slice `errors[-10:]` limits printing to the final 10.